**Decision guide: does the Pipedrive connector for Claude fit your team?**

The official Pipedrive connector gives Claude access to data in the Pipedrive CRM (customer relationship management system). These questions, answered from its Claude marketplace listing, help a sales team judge the fit.

**Is your plan covered?** The listing says the connector is available on all paid Pipedrive plans.

**Do you need a developer?** By the listing's account, neither coding nor a custom integration is required.

**Who is responsible for it, and what can Claude reach?** Pipedrive builds and maintains the connector, according to the listing, which also states that it authenticates through secure OAuth. Claude is given live CRM data, and the user's existing Pipedrive permissions continue to apply.

**Can it read the records you use?** Thirteen retrieval tools are listed:

- Activities: `getActivity`, `getActivities`
- Deals: `getDeal`, `getDeals`
- Notes: `getNote`, `getNotes`
- Organisations: `getOrganization`, `getOrganizations`
- Persons: `getPerson`, `getPersons`
- Stages: `getStage`, `getStages`
- Lead conversion: `getLeadConversionStatus`

**Do your daily tasks resemble its examples?** The listing's sample prompts ask Claude to show open deals over €10,000 that have gone two weeks without an update, and to find every contact at a company called Acme along with recent interactions. Others add the day's meeting notes to a deal with a follow-up activity for next Monday, move the Acme deal to the Proposal Sent stage with a follow-up on Friday, and create a contact, Sarah Lee at TechCorp, linked to an organisation that already exists in the CRM.